# An annotated service-registry entry for Claude Sonnet 5.6

Teams often keep an internal record of each model they depend on. The YAML below is such a record. Its field names are the team's own, and they are not Claude API parameters.

```yaml
model: Claude Sonnet 5.6
id_default: claude-sonnet-5-6
id_bedrock_runtime: global.anthropic.claude-sonnet-5-6
status: Active (latest)
released: 2026-12-21
earliest_retirement: 2027-12-21
reliable_knowledge_cutoff: 2026-10
training_data_cutoff: 2026-10
accepts: [text, images]
returns: [text]
max_output_tokens: 128K
```

**Two ID fields.** Five of the model's six platforms share `id_default`: the Claude API, Microsoft Foundry, Claude Platform on AWS, and both the Google managed and Anthropic managed versions of Claude Models on Google Cloud. The second field exists for Amazon Bedrock (bedrock-runtime) alone.

**`earliest_retirement`.** The commitment is "not sooner than" December 21, 2027, a year after release, so the field name avoids implying a scheduled shutdown.

**Two cutoffs.** The reliable knowledge cutoff is the date through which a model's knowledge is most extensive and reliable. For Claude Sonnet 5.6, it and the training data cutoff both fall in October 2026. Claude Opus 5.6 has the same reliable cutoff, while entries for Claude Fable 5.2 and Claude Haiku 5.5 would read June 2026.

**`accepts` and `returns`.** A request may mix text and images inside the 1M-token context window, and the reply is text.

**`max_output_tokens`.** Anyone copying this entry from a Claude Sonnet 5.5 record should drop any note about 300k output. That ceiling applies on the Message Batches API with the `output-300k-2026-03-24` beta header, and only for Claude Opus 5.5, Opus 5, Opus 4.8, Opus 4.7, Opus 4.6, Sonnet 5.5, Sonnet 5, Sonnet 4.6, and Haiku 5.5. Claude Sonnet 5.6 is absent from that list.